**Using a Linux toolchain from Claude Desktop on Windows**

A Windows user whose project depends on the Linux tools and paths of a WSL 2 distribution can have Claude Code work inside that distribution. Execution stays on the same computer, and Claude uses the toolchain and native paths found there. In the Code tab of Claude Desktop, the environment to choose for this at the start of a session is WSL, which is offered on Windows only.